Prompt-assembly code, the logic that builds `tools`, `system` and `messages` for a Claude API request, is where working prompt caching tends to break later. Typical culprits are a new dynamic field in the system prompt, a feature that rewrites history, and a tool list that is no longer deterministic. Any of these causes a miss on every request and may escape notice for months. Each change to this code calls for another look at the response's `usage` fields.